A developer who wants working examples of long-running agent primitives built as native Claude Code hooks can begin from a ready-made `.claude/` folder instead of an empty one. The intended workflow is to copy that folder into a project and then adjust the file paths and matching rules until they suit the codebase. Anthropic publishes the folder in the `claude-code-config` directory of its GitHub repository anthropics/cwc-long-running-agents, where it is described as a set of example implementations.